Editors at a crossword publisher rely on a sidebar that explains why Claude rated a clue as too hard. After a new Claude model is added to the rotation, the sidebar is blank for some ratings, although the request code is unchanged.

The likely cause is the `display` setting in the Claude API's `thinking` field. Its default is set per model, so a request that leaves it out gets whatever that model uses. Many models default to `"omitted"`, which returns thinking blocks with a signature and no text. Anthropic's Thinking configuration reference lists the defaults by model.

Setting `display` to `"summarized"` explicitly asks for summary text without relying on the default. Claude Opus 5.6 and Claude Sonnet 5.6 can still return an empty block with `"summarized"`, even in a response that ends normally. An empty block with a signature is valid and goes back like any other.